Players in a tabletop role-playing app share a campaign wiki that mirrors what their game-master agent remembers: characters met, towns visited, debts owed. The developer wrote a handler branch for `memory_store.updated`, guessing the name from `session.updated` and `environment.updated`. The wiki has never refreshed.

That type does not exist among Claude Managed Agents webhooks, and its absence is deliberate. A memory store sends webhook events only when it is created, archived or deleted. Individual memories and memory versions send none, so an agent writing or revising a memory triggers no delivery.

Per-memory change tracking is done by polling the memory-versions endpoints. The app can run a timed job that polls them, compares the results with what the wiki already shows, and updates the affected pages. The `memory_store.deleted` webhook remains useful as the single, final signal that a store and all its memories are gone.